**Q: How do I hand a managed agent a task and also tell it what "finished" should look like?**

Send an outcome event, the default kickoff in Anthropic's launch-your-agent skill for Claude Managed Agents. A `user.define_outcome` event posted to `/v1/sessions/$SESSION_ID/events` combines the task (`description`), a definition of done (`rubric`) and a retry budget (`max_iterations`, default 3, maximum 20). The agent starts immediately.

```bash
ant beta:sessions:events send --session-id "$SESSION_ID" <<YAML
events:
  - type: user.define_outcome
    description: <task>
    rubric: {type: text, content: "<rubric markdown>"}
    max_iterations: 3
YAML
```

The rubric can also be a file. Upload it first through the Files API (`POST /v1/files`), which is out of beta and needs no extra beta header, then pass the id:

```json
"rubric":{"type":"file","file_id":"file_..."}
```